**`s3_mount` and `s3_object` sessions: Send Events does not wait**

`s3_mount` and `s3_object` are S3 resources that a Managed Agents session on Amazon Bedrock can have, and either one changes how Send Events (`POST /anthropic/v1/sessions/{session_id}/events`) behaves in the beta API. In such a session the request does not wait for the sandbox, and it still succeeds if the sandbox does not start. Messages that the session accepted are kept in that case, so they should not be sent again.